Marguerite operates a gateway that should accept event POSTs only from a short list of known MCP servers. Her plan is to check the shared-secret signature and treat a match as proof of the sender.

A match cannot show that. Symmetric HMAC does not prove which server sent a delivery, because the secret is shared with the endpoint. For gateways that allowlist known servers, the MCP Events Extension (SEP-3415, created 2026-10-05, status Final) defines asymmetric signing, through which a server proves its identity to a webhook endpoint; Standard Webhooks' asymmetric path is `v1a,`.

Two cautions apply. Asymmetric signing is optional, to spare simple and serverless servers key management, so not every server will offer it. And the key has to come from an origin the client already authenticates, never from the delivery itself, or Marguerite's allowlist becomes trust-on-first-use.